**A local group says it's an "Approved Claude SMB Trainer." I assumed that meant they went through training run with Anthropic. True?**

Yes, according to Anthropic's fall announcement for Claude for Small Business. Approved Claude SMB Trainers were trained at dedicated "Train the Trainer" events that Tenex and Anthropic hosted in San Francisco and New York City over the summer. Anthropic said that in the coming weeks it would announce community-run Claude workshops hosted by these trainers. It put the scale at more than 150 trained organizations, which it said would run over 750 workshops in their own communities.